# Reference cards: `managed-agents-2026-04-01` and `agent-memory-2026-07-22`

These cards describe the values that enable Claude Managed Agents, Anthropic's beta product for running persisted agent configurations in sessions. Because the product is in beta, each API request needs the header that fits its endpoint.

## Card 1: `managed-agents-2026-04-01`

- **Enables:** Agents, Sessions, Environments and Deployments; Events, Session Resources and Session Threads; Outcomes and Multiagent; Vaults and Credentials.
- **Does not cover:** memory store endpoints.
- **With the Anthropic SDK:** added automatically on the Managed Agents namespaces, for example `client.beta.agents.*` and `client.beta.sessions.*`.
- **Passed by hand when:** files are listed for a single session, meaning `files.list` is filtered by `scope_id`. This is the exception to the SDK's automatic handling.

## Card 2: `agent-memory-2026-07-22`

- **Enables:** Memory Stores.
- **Relation to card 1:** a replacement on memory store endpoints. It stands where `managed-agents-2026-04-01` would otherwise stand and is never combined with it there, since sending the two together on a memory store request produces a 400.
- **With the Anthropic SDK:** added automatically on every `client.beta.memory_stores.*` call, so application code passes nothing.

## Reading the cards together

Choose a card by the endpoint that receives the request. A call about a vault or a deployment falls under card 1, and a call to a memory store endpoint falls under card 2. In SDK code the choice is already made by the namespace, which leaves the `scope_id` file listing as the place where a developer writes a header value out.